Guests of an escape room business chat with a puzzle hint bot built on Claude, and a developer there is labeling a chart of the encrypted data that lands in the company's bucket. The open question is where day zero belongs: when the chat ends, when someone notices the file, or somewhere else.

Enterprise Frontier Safeguards (EFS, in beta) counts from the moment the customer sends the request. The data is Sealed Safety Data: prompts, responses, and model reasoning, encrypted in Anthropic's format. Its retention period is up to 28 days from that send time on Claude Platform, Claude Platform on AWS, and Claude Models on Google Cloud (Anthropic managed). So the chart's axis starts at the request. For an Amazon S3 bucket on Claude Platform, a footnote is needed, because old versions and some objects stay longer.